**Applying one triage role to every person's threads**

A triage role in a Slack request channel has to work for all requesters, including people who never saw the setup message. Requesters trigger it by writing `@Claude` in their posts, so that habit belongs in a pinned message or the channel topic. What extends the role beyond the sender's own threads is Claude Tag's channel memory, and the wording that saves a role there is "remember for this channel", as in `@Claude remember for this channel: ...`.